**Our stack lives on AWS. Which of the AWS options for running Claude support the memory tool, and do any of them narrow the model choice?**

Three AWS routes support it: Amazon Bedrock, Amazon Bedrock (bedrock-runtime), and Claude Platform on AWS. On each one, the memory tool is available through the Messages API with all models, and its status is stable.

The memory tool gives Claude a directory of files that persist between sessions. Because it operates client-side, the storage is yours whichever AWS route you pick: Claude requests an operation on a path under `/memories`, your handler carries it out, and the result goes back in a `tool_result` block.